To keep using fast mode past November 30, 2026, when it ends for Claude Opus 4.8, a developer changes one value in the request. The `speed: "fast"` setting, which asks for fast mode, stays untouched, while the model `claude-opus-4-8` is swapped for another. Anthropic's changelog entry of October 30, 2026 gives the replacement as Opus 5.5, so the migrated request uses these values:

```
model: claude-opus-5-5
speed: "fast"
```